**Fields of `external_user_details`**

On a user profile returned by the Claude API (beta `BetaUserProfile`, a record of an entity that a platform serves), `external_user_details` holds these platform-stated fields, each `null` until supplied:

- `account_status` is `active`, `suspended` or `blocked`.
- `entity_type` is `individual`, `business`, `non_profit` or `government`.
- `country` is an ISO 3166-1 alpha-2 code.
- `email_hash` and `name_hash` are hashes computed by the platform.
- `onboarded_at` is when the entity opened its account with the platform, in RFC 3339 format (UTC).
- `reference_id` is the platform's own reference for the entity.

The legacy `user-profiles-2026-03-24` and `user-profiles-2026-08-18` beta headers do not return this object.